**Q: Claude registers itself at my `/register` endpoint without trouble, so I figure the same body parser will handle `/token` too. Right?**

Don't count on it, because the two endpoints take different content types. Dynamic client registration, where Claude registers itself as an OAuth client at `/register`, uses `application/json` per RFC 7591 section 3.1. Claude's requests to `/token`, covering the initial token exchange and every refresh, use `application/x-www-form-urlencoded` per RFC 6749 section 4.1.3.

A working `/register` shows only that JSON parsing is in place. If the framework behind your remote MCP server's authorization server parses JSON only, `/token` can return `415 Unsupported Media Type`, and you'll need to register a form-urlencoded body parser for it.